# From 0.2.0 to 1.0.0: the October 2026 releases of Anthropic.GoogleCloud

Anthropic.GoogleCloud is the Google Cloud package of the Anthropic C# SDK, which is developed in the repository anthropics/anthropic-sdk-csharp. Three versions of the package were released within eight days in October 2026, and each changed a different part of it.

Version 0.2.0 was released on 2026-10-14 and concerned observability. It gave the client native support for OpenTelemetry tracing. In OpenTelemetry, a trace describes work as a series of spans, each of which records one operation, and this release let a C# application collect spans from the SDK itself.

Six days later, on 2026-10-20, version 0.3.0 changed which endpoints the package worked with. The Google Cloud integration moved to the v1 endpoints, and the same release added the organization endpoint. Both changes were listed as features, and neither was marked as breaking.

The next day, 2026-10-21, brought version 1.0.0. Its one change was support for the new API version 2026-10-21, whose name matches the release date. That addition was listed twice: once as a feature and once under the heading for breaking changes. Of the three releases, 1.0.0 was the only one to carry a breaking-change warning.

| Version | Release date | What it delivered | Marked as breaking |
|---|---|---|---|
| 0.2.0 | 2026-10-14 | Native OpenTelemetry tracing in the client | No |
| 0.3.0 | 2026-10-20 | The v1 endpoints and the organization endpoint | No |
| 1.0.0 | 2026-10-21 | Support for API version 2026-10-21 | Yes |

A package version and an API version are separate identifiers here. The number 1.0.0 names the C# package release, and 2026-10-21 names the API version that the release added support for.